**Where should an unrecognized `section` go?**

*I bucket Security posture controls from the Compliance API by `section`. If a value turns up that I haven't mapped, I planned to fold it into my nearest existing bucket. Reasonable?*

Give it a bucket of its own instead. More `section` values can be added, and an unknown one should be treated as a separate section. Grouping by whatever string arrives does this automatically. In Python, with the parsed response in `posture`:

```python
groups = {}
for c in posture["controls"]:
    groups.setdefault(c["section"], []).append(c)
```

There are currently 10 values to map: `identity_access`, `data_privacy`, `capabilities`, `connectors_integrations`, `chats_desktop_mdm`, `cowork_admin_console`, `cowork_desktop_mdm`, `claude_code_admin_console`, `claude_code_managed_settings`, and `healthy_adoption`.